Architects at Olivia's firm send large drawings during design reviews and sometimes need a site foreman added by telephone. Building their Linux client, she looks for a progress readout and a way to describe a phone invitee. The Zoom Video SDK for Linux has `FileTransferProgress`, which reports `transferredSize` and `totalSize` as `unsigned long long` values and `percentage` as a float, ready for a progress bar. `InvitePhoneUserInfo` holds `countryCode`, `phoneNumber` and `displayName`. One more name is easy to mistype: the streaming join context struct is `ZoomVideoSDKSteamingJoinContext`, spelled "Steaming" without the r. All three appear in the Linux API reference of the partner-built Zoom plugin for Claude.

```cpp
void update(const FileTransferProgress& p, InvitePhoneUserInfo& invite,
            const zchar_t* code, const zchar_t* number, const zchar_t* name) {
    float percent = p.percentage;
    invite.countryCode = code;
    invite.phoneNumber = number;
    invite.displayName = name;
}
```